**Worked example: a delegated discovery task at Bristol Myers Squibb**

Anthropic's case study "Speeding up new medicine discovery" outlines a way of working that Bristol Myers Squibb (BMS) was considering: autonomous task work with a human in the loop, using Claude's most powerful available models. The case study presents it as a forward-looking idea rather than a deployed system.

One of its examples runs as follows.

1. An employee hands Claude a task, which is to connect lab notebooks and past studies in order to find new avenues for drug discovery.
2. Claude reasons through which internal systems to use and how to structure the work.
3. In doing so, Claude draws on BMS's library of MCP integrations, the connections between Claude and the company's data sources.

A human stays in the loop. The second example in the case study has the same shape but a different subject, namely resolving an HR or IT request that spans several systems.

Part of the discovery example already had a counterpart in practice. BMS scientists were using Claude to connect lab notebooks and earlier studies, which helped them spot drug discovery opportunities and investigate more quickly across a wider range of data. Teams were also exploring whether Anthropic's newly announced Claude Science could accelerate early-stage discovery.

The case study places the idea within a trend: the scope of work that BMS entrusted to Claude grew with each model generation. It adds that with Claude Opus, for which it names no version, BMS experts were treating Claude as a PhD-level advisor and thought partner.